A head of security at a logistics company is preparing a quarterly report and has to choose one number that shows whether his team is improving. He is torn between counting scans run and counting issues found.

Anthropic proposes a different measure on its webinar page "Claude Security: Putting Claude to Work for Defenders". It states: "The metric that matters for security teams today is time from scan to shipped fix." That measure starts when code is scanned and stops only when the fix has shipped.

Anthropic says its product Claude Security is built around closing that gap. Claude Security scans a codebase the way a security researcher would, validates each finding before it reaches the team, and generates a targeted patch that can be opened and worked through in Claude Code. If he adopts Anthropic's view, his report tracks the time from scan to shipped fix.